# Where work runs in Claude Desktop on Claude for Government

Claude Desktop, the desktop application in Claude for Government, has three modes. Chat handles simple conversations, Cowork handles longer tasks with a local workspace folder, and Code is for software development. For a security reviewer, the useful distinction among them is where each one executes commands.

Chat and Cowork share a sandbox: a dedicated virtual machine that runs locally on the user's device. Cowork uses it for shell commands and model-written code, and Chat uses it for its file-analysis steps. In Claude for Government, the code and shell commands that Claude runs in those two modes always go through this virtual machine. Code sessions follow a different path, because they run on the workstation itself and not in the virtual machine.

The virtual machine does not hold the whole product. Four components live in the Claude Desktop application on the user's device:

- the agent loop
- the built-in file tools
- web fetch
- the connector client

A Cowork task therefore spans two places. When Claude fetches a web page or calls a connector, the desktop application does the work. When Claude runs a script it has written, that script executes inside the virtual machine.

Reviewers who need the detailed threat model and isolation design should ask for the security architecture overview. Access to it, and to other assurance materials such as the SOC 2 Type 2 report and the penetration testing summary, is requested through the Anthropic Trust Center at trust.anthropic.com.